**Test plan: proving that two roles stay separate on Claude Platform on AWS**

An application built on Claude Managed Agents uses two AWS IAM roles. Claude Platform on AWS maps each route to one action in the `aws-external-anthropic` namespace, which makes the expected result of every test predictable.

```text
Observer: GetEnvironment, GetSession
Operator: ProcessEnvironmentWork, UpdateSession
```

| Request | Observer | Operator |
| --- | --- | --- |
| `GET /v1/environments/{id}/work/stats` | allowed | denied |
| `GET /v1/environments/{id}/work/poll` | denied | allowed |
| `POST /v1/environments/{id}/work/{work_id}/heartbeat` | denied | allowed |
| `GET /v1/sessions/{id}/events/stream` | allowed | denied |
| `GET /v1/sessions/{id}/threads/{id}/stream` | allowed | denied |
| `POST /v1/sessions/{id}/events` | denied | allowed |
| `POST /v1/sessions/{id}/threads/{id}/archive` | denied | allowed |

The second row is the one most likely to be predicted wrongly. `GetEnvironment` covers four reads: the environment, its `/work` route, a single `/work/{work_id}` item and `/work/stats`. Polling uses `GET` as well, yet it belongs to `ProcessEnvironmentWork`, along with `POST /v1/environments/{id}/work/{work_id}` and the `/ack`, `/heartbeat` and `/stop` routes under a work item. Add a variant that gives the Observer `UpdateEnvironment`; all five routes must remain denied.

Streaming needs no dedicated permission. `GetSession` opens the session stream and the thread stream, and it also serves the non-streaming reads of events, resources, threads and thread events.

For the Operator, extend the table with the resource writes that `UpdateSession` permits: `POST /v1/sessions/{id}/resources`, `POST /v1/sessions/{id}/resources/{id}` and `DELETE /v1/sessions/{id}/resources/{id}`. Because the Operator lacks `GetSession`, it can post an event to a session but cannot read the stream. Every request in this plan is a Data event in AWS CloudTrail.